**Q: As I understand it, moving a Managed Agents memory to another path on Amazon Bedrock means deleting it and creating a new one, which would give it a new ID. Is there really no rename?**

There is a rename, and the ID survives it. In the beta Managed Agents memory store API on Amazon Bedrock, call the Update a Memory endpoint, `POST /anthropic/v1/memory_stores/{memory_store_id}/memories/{memory_id}`, with the optional `path` body parameter (a string or null) set to the new location:

```json
{"path": "/projects/archive/launch-plan.md"}
```

The memory, a text document in the store, moves to that path and keeps its `id`. Because this body has no `content`, the text is untouched. The reverse also holds: if you omit `path`, the memory stays at its current path, which suits an update that changes only the text.